For a quarterly review at a home-care agency, Felix wants Claude to produce a visual mockup, a presentation deck and a written report in the newer tools he has heard about. The agency's Claude Enterprise organization has accepted Anthropic's Business Associate Agreement (BAA), and he asks whether those tools come under it.

The tools he means are Claude Design, Claude Slides and Claude Docs. All three are beta features, and none of them is covered under Anthropic's BAA. If Felix wants the work to stay within the agreement, the core chat features of Claude Enterprise are the place for it. Chat and artifacts in chat are eligible, and so is file creation and code execution, excluding network access and external sites. That eligibility requires the Primary Owner to have activated HIPAA compliance under "Data and privacy" and accepted the BAA.